To buy time while a customer finishes signing a rental agreement in the browser, Olu has his remote Model Context Protocol (MCP) server return an empty "still need input" result. His logs show Claude calling back immediately, again and again, until the tool call fails.

Olu is using MCP elicitation on specification version 2026-07-28, where a server asks for input by returning an `input_required` result. One such result and the call that answers it make a round. An `input_required` result with no `inputRequests` and no upload targets isn't a way to wait, because Claude calls again at once and each call uses up a round. In a chat conversation, a tool call should keep to nine rounds, and past that it can fail. When the signing isn't complete, Olu should return a result with `isError: true` that says what is missing.